"Outbound-only" is easy to misread in the context of MCP tunnels on Claude Platform (research preview). It does not say that requests only leave your network. The term applies to the connection, which cloudflared, the tunnel connector you run, initiates from your network toward Cloudflare's edge servers. The MCP requests carried on that connection move the opposite way, from Anthropic toward your network and on to your MCP server.